**Using your own MCP server alongside a claude.ai connector**

Your MCP server is defined in the runner host's `.claude.json` or in the repository's `.mcp.json`, yet it isn't connected in some sessions of a Claude Code self-hosted environment (public beta for Team and Enterprise plans). Compare its name with the claude.ai connectors those sessions received. When the names match, your server is the one left unconnected. Rename it so that it differs from the connector, and the session can work with the two together.